Rahul joined a logistics company's API team and opened an interactive Claude Code session in their repository. Two lines in the conversation view made him think his checkout was missing something:

```text
Instruction file not loaded (a Read deny rule covers it):
path: .claude/rules/shared.md
```

The file was present on disk. This notice means that a memory file, one that holds instructions for Claude, exists but wasn't loaded because a read restriction is in force. The parenthetical gives the reason, and the `path:` line names the file. Before v2.1.292, the file appeared at the end of the same line, after the reason.

Rahul asked his lead, who confirmed that the team had blocked this file on purpose. When the restriction is intended, there is nothing to do, and the session runs without that file's instructions. Otherwise, the stated reason determines the fix.